**Q: I've built plenty of query strings with repeated keys, but I gather the TRES Finance ledger wants multiple values in one key. Correct? And do I write switched-off flags as false?**

You have the first part right. According to the tres-ledger-link skill in the TRES Finance plugin for Claude Code, multi-select filter values are comma-joined into a single key and never given as repeated keys.

```
?platforms=ethereum,bsc              (correct)
?platforms=ethereum&platforms=bsc    (never)
```

Switched-off flags are simply left out. A boolean filter such as `showSpam` or `missingFiat` appears only when it is `true`, and the skill forbids `=false` on any boolean, since `false` is already the default.